Memory store endpoints in Claude Managed Agents switched beta headers with the July 2, 2026 release. From that release they took `agent-memory-2026-07-22` where `managed-agents-2026-04-01` had been used before:

```http
anthropic-beta: agent-memory-2026-07-22
```

The two values can't be combined on these endpoints, because a request that carries both returns a `400` error. Code that filled in `betas` itself on memory store calls had to remove the older string and put the newer one in its place, rather than list them side by side.